**Retiring the machine that runs a Claude Enterprise MCP tunnel**

When the host or cluster behind an MCP tunnel is due to be retired, the order of work is to add first and remove second. Bring up another install of the tunnel stack where the tunnel should live next, then take away the old one. For that period the tunnel runs on several clusters or hosts. The same arrangement, kept in place, is also the answer when the tunnel has to keep serving after one cluster or host stops.